**Q: I know .NET hosting well but not MCP. What does the entry point of a stdio server look like with the C# SDK?**

It's a console application in which you create an empty host builder, register the Model Context Protocol (MCP) server with the standard I/O transport, then build and run. The pattern in `Program.cs` is:

```csharp
using Microsoft.Extensions.DependencyInjection;
using Microsoft.Extensions.Hosting;
using ModelContextProtocol;

var builder = Host.CreateEmptyApplicationBuilder(settings: null);

builder.Services.AddMcpServer()
    .WithStdioServerTransport()
    .WithToolsFromAssembly();

var app = builder.Build();

await app.RunAsync();
```

Use `CreateEmptyApplicationBuilder` here instead of `CreateDefaultBuilder`, so the server writes no extra messages to the console; only STDIO servers need that precaution. The project references the `ModelContextProtocol` and `Microsoft.Extensions.Hosting` NuGet packages.